**Review notes: moving a Ruby service from the Claude API to Claude in Amazon Bedrock**

The pull request replaces the client with the Ruby SDK's `bedrock-mantle` client. `bedrock-mantle` is the Amazon Bedrock endpoint that serves Claude through the Messages API.

```ruby
require "anthropic"

client = Anthropic::BedrockMantleClient.new(aws_region: "us-east-1")

message = client.messages.create(
  model: "anthropic.claude-opus-5-5",
  max_tokens: 1024,
  messages: [{role: "user", content: "Hello, Claude"}]
)
```

**The call itself is correct.** The model ID for Claude Opus 5.5 carries the `anthropic.` provider prefix that Bedrock model IDs use.

**Fallback needs rework.** The pull request description says a follow-up will restore server-side fallback by adding the `fallbacks` parameter to this request. That parameter is not available on `bedrock-mantle`. Please implement the client-side fallback pattern instead.

**Attachments need a new design.** The description also notes that the service passes images and documents by URL and refers to uploads through the Files API. Neither URL sources nor the Files API is offered on this endpoint, so both paths must change before the merge.

**The nightly jobs cannot move as they are.** One planned job submits work through Message Batches, and another reads the Usage and Cost endpoint. `bedrock-mantle` has neither. The same holds for the Models, Admin and Compliance endpoints, so search the repository for calls to those.

**These features can stay.** The service's use of prompt caching, thinking, citations and structured outputs is supported on `bedrock-mantle`. If the team adopts Resumable Messages later, it is available here in beta.